Between 15 and 40 companies per sector is the goal for keeping a deal flow digest's coverage manageable. The count refers to resolved, operating companies, meaning names that S&P Global's identifier system recognizes and whose `status` is "Operating". Across a multi-sector digest these lists might add up to 50–100+ companies. The figures come from the universe-building step of funding-digest, a skill in the partner-built S&P Global plugin.